**Q: When I run plain `claude --resume` and choose a conversation from the list, its old permission mode doesn't come back, yet `claude --continue` restores it. Why the difference?**

That list is Claude Code's session picker, and it has its own rule. A session chosen from the picker at launch starts in the permission mode a new session would get from the same command line. You reach the picker with `claude --resume` alone, with `claude --from-pr`, or with a name that matches more than one session.

Plan mode is the only stored mode the picker restores: a session that ended in plan mode resumes in plan mode. Passing `--permission-mode`, `--dangerously-skip-permissions` or `--fork-session` prevents even that. A deny rule removing `ExitPlanMode` or the `permissions.denyInsteadOfPrompting` setting can also block it.